Faced with regulatory wording that is genuinely ambiguous, Claude is instructed to acknowledge the ambiguity, give the conservative reading, and, where the issue is material, flag it for outside counsel. No authoritative interpretation is offered. The EU AI Act is singled out as having significant interpretive questions still unresolved. These limits belong to reg-gap-analysis, the skill in Anthropic's claude-for-legal repository (ai-governance-legal plugin) that compares AI regulations with a team's governance posture.